The position reported in a Claude API "bound to a different conversation" error marks the first failing thinking block, so treat it as the starting point for removal. If the 400 begins with `messages.5.content.1`, delete that block, then any `thinking` or `redacted_thinking` block after it in `messages.5`, then all such blocks in later messages. Retry afterward, and never add the removed blocks back in following requests. This is the block-stripping fix, the alternative to the beta `"drop_block"` setting.